**Q: I assume the MCP Inspector hides my auth header in the keychain like it does env vars? Also, can I attach `_meta` to every request?**

The header assumption is wrong. In a catalog entry, `headers` is a flat object of HTTP headers for an SSE or Streamable HTTP server, and it is saved in `mcp.json` exactly as written. A credential placed in a header stays in the file and does not move to the secret store, unlike a stdio server's `env` values. Check the headers before you share or commit that file.

For `_meta`, use the `metadata` field. It is a default `_meta` object merged into every outgoing request, and its values may be any JSON:

```json
"headers": { "X-Tenant": "acme" },
"metadata": { "run": 3 }
```